At Fatima's company, production changes are signed off in an existing ticketing system, and engineers work through a deployment checklist before each release. She is adding an agent to the process and doesn't want sign-off to shrink to a yes/no prompt in somebody's terminal.

Custom tools in the Claude Agent SDK serve both parts. They are the way to integrate external approval systems, connecting the agent to existing ticketing, workflow or approval platforms. They are also the way to implement domain-specific interactions tailored to an application's needs, such as code review interfaces or deployment checklists.

The SDK's `canUseTool` callback and `AskUserQuestion` tool, which surface Claude's approval requests and multiple-choice questions, cover most approval and clarification scenarios. Fatima's needs fall outside them, so she creates one custom tool that connects to the ticketing system and another that presents the checklist.